**Q: Who actually builds the eval set in the single-agent-loop-kit, and how is it decided which tasks go in?**

The Baseline step of Anthropic's kit hands the job to `/claude-api build-eval`. Claude tells it what already exists, so that it adapts and extends those evals instead of starting again. The set it asks for covers each subagent roughly in proportion to its traffic. It also has a task for each chain of subagents that the kit's inventory lists under `chains_with` and that the coupling map shows in production, since shared context matters most in those chains. If the product is conversational, the set includes multi-turn tasks as well.